**Getting `xhigh` effort with ultracode on in Claude Code**

One command-line value asks Claude Code for two things at once: the `xhigh` effort level and ultracode switched on. It needs v2.1.203 or later. The value is `ultracode`, passed to the `--effort` flag as `claude --effort ultracode`. Like any `--effort` choice, it covers the current session without persisting, and the model determines which effort levels are offered.